**Briefing: Claude in treasury and regulatory filing support**

**Context.** Anthropic's guide "The AI investment firm" covers fund finance and treasury together as back-office work. It says that fund finance suits Claude for Excel with fund-administration skills, used alongside the rest of the Claude for M365 suite, because the work gets audited and follows set rules in Excel. One of the main use cases it lists pairs margin and cash tracking with support for regulatory filings.

**Treasury.** The guide assigns Claude four jobs. Claude explains how margin moved from one day to the next, and it compares financing terms across brokers. It also tracks balances held across banks, brokers, and wallets, and it drafts the daily cash note.

**Regulatory filings.** Agents assemble the data for a filing and draft a comparison with the prior filing, and both are done for the preparer. The guide's examples differ by jurisdiction. In the US they are Form PF and Form ADV. In the UK and EU they are Annex IV reports under the AIFMD, the Alternative Investment Fund Managers Directive.

**Stated outcome.** For fund finance and treasury as a whole, the guide says: "The close takes less time, and the team can run shadow calculations every period. Auditors can trace each figure to its source." A shadow calculation is one run separately and checked against the fund administrator's figure.